**Q: None of our Slack channels have guests in them. Am I right that the Claude Tag guest policy makes no difference for us at the moment?**

Yes. In the beta Claude Tag API, `BetaClaudeTagGuestPolicy` changes nothing in a channel without Slack guests. It sets what Claude does in a Slack channel while a Slack guest is in it, and during that time it applies to everyone in the channel, not just to the guest. The policy is one of three types:

- `BetaClaudeTagGuestPolicyAllow`
- `BetaClaudeTagGuestPolicyRestrict`
- `BetaClaudeTagGuestPolicyChannelOnly`

More types can be added, so these three should not be treated as a closed list.